**Q: I work on a review team and spend most of the day clicking from screen to screen in Sumsub. Someone told me that with Sumsub connected to Claude I could sort my queue and even get reports drafted without opening those screens. Is that really what it offers?**

Yes, that matches what Sumsub's Claude marketplace listing describes. It names four kinds of work you can do without clicking through the Sumsub Dashboard: triaging your review queue by risk, assembling due-diligence dossiers, investigating suspicious activity and drafting regulatory reports. For reports, the verb the listing uses is "draft". These tasks run through a connection between Claude and your Sumsub account, with requests made in plain language.